Store, recreate, verify: an engineer follows that order on each host after a connect token leaks from a Claude Enterprise MCP tunnel that runs on Docker Compose. Change into the deployment directory of the install before starting. The replacement token is saved in the file `data/connect-token`. Running `docker compose up -d --force-recreate --no-deps tunnel-client` then recreates the tunnel client. The job ends with reading `docker compose logs tunnel-client`, where you want to see `relay authenticated` and to find no line that says `at capacity`.